**A conversation about the slowest one percent of Claude API tasks**

**Mara:** Median latency is fine, but p99 is bad. I want to hedge: if a task passes a deadline, launch a duplicate and keep whichever attempt finishes first.

**Tunde:** Before that, do we know why those tasks are slow? Two ordinary causes are worth ruling out. Compare the SDK client's timeout and retry settings with our latency target. Then look at how close we run to the rate limit. Without headroom we get 429 responses, and the retries that follow can become the tail themselves.

**Mara:** Say both check out. Then a hedge fixes it?

**Tunde:** It depends on the cause. Hedging is expected to help mainly when a task was slow through sampling variance or a stall. If the task is slow because the work is long, the duplicate is long as well and we gain little.

**Mara:** And the bill?

**Tunde:** Every task that reaches the deadline pays for a second attempt. Cancelling the slower attempt reduces that charge. The total extra cost rises with the share of tasks that reach the deadline, so an early deadline that many tasks cross is the expensive choice.

**Mara:** Our summarizer only returns text. The ordering agent calls a tool that places orders.

**Tunde:** That decides the scope. A hedge runs the operation twice, so it is only for operations where running twice is safe. The summarizer is a candidate. Placing an order twice is not harmless, so the ordering agent stays unhedged.

**Mara:** I'll sort the slow summarizer tasks into long ones and stalled ones first.